**Can Autosheet handle ordinary spreadsheet chores, like formulas and charts? I think it does formatting too.**

Yes, and you're right about formatting. Autosheet, the Claude plugin that runs a spreadsheet agent in Google Sheets, lists these jobs among its everyday tasks. On the formula side it can create new ones, fix existing ones and explain what they do. For analysis and presentation it builds charts, pivot tables, analyses, reports and dashboards. Formatting and styling work at several scales: individual cells, ranges and entire sheets. You ask for any of these by giving Claude a plain-language prompt along with the Google Sheets URL or ID.